# The intended scope of `prefix_mismatch_behavior: "drop_block"`

`prefix_mismatch_behavior: "drop_block"`, nested under `thinking.block_binding` and sent with the beta header `thinking-binding-controls-2026-08-01`, has the Claude API drop invalid thinking blocks on preserved-thinking models such as `claude-fable-5-1`. It has two proper uses: keeping existing conversations going while they hold a change you're fixing, and planned drops, such as after your own summary. It shouldn't stay on to conceal a change that your code continues to make. Once the invalid blocks are out of the history, you can stop sending it.